An online bike shop's inventory agent has a dozen sandbox scripts that call Claude. The developer plans to move only the ones that throw errors and leave the rest alone.

Errors are the wrong filter. For code in a `limited` cloud sandbox in Claude Managed Agents (beta), the list of Claude API calls to move has two groups, and both count even if the calls still work:

- Every call that uses another organization's key. That is a key whose owner differs from the organization running the session and isn't a trusted organization. A Claude Code routine token from a trusted organization still counts as another organization's key.
- Every call in the category of calls that fail with a key from any organization.

Many restricted calls are still accepted before December 14, 2026, so the developer should build the list from these two groups rather than from error logs.